Someone who uses the Claude Console through an individual account has no way to create an Admin API key, the credential used for programmatic management of an organization on Claude Platform. The way forward is to set up an organization first. That setup happens inside the Claude Console at `platform.claude.com/settings/organization`, the page named Organization settings.